Photos and manuals for a bicycle-repair app already sit on a public image host. The developer hopes to skip moving bytes around, either by giving Claude each address or by uploading every manual once and referring to it later.

On Amazon Bedrock's `bedrock-runtime` endpoint, both shortcuts are closed. URL sources, where a request names a web address for an image or document, are not supported as an input source. The Files API is not supported as an input source either. Web fetch, a server-side tool, offers no way around this, because server-side tools are also unsupported on this endpoint.

The limit applies to how content is supplied. PDF support itself is available on Bedrock through both the Converse API and the InvokeModel API, so the manuals remain usable once the design stops depending on links or uploaded-file references.